**Fixing the chat path is only part of the migration**

A team may clean up its live requests to `POST /v1/messages` and overlook the code that estimates prompt size or queues bulk jobs. Under Claude API version `2026-10-21` both of those are affected. The breaking changes for the Messages API extend to token counting, and they cover every individual request in a Message Batch that was created with the new version.